**Giving useful guidance when a plugin script fails**

So that a failed script leads to a helpful message, a Claude Code plugin command can invoke the script with a fallback that prints an error marker (`${CLAUDE_PLUGIN_ROOT}` is the plugin directory, `$1` the file path):

```markdown
!`node ${CLAUDE_PLUGIN_ROOT}/scripts/process.js $1 2>&1 || echo "ERROR: $?"`
```

A failure is met with likely causes, troubleshooting steps and alternative approaches, while a success leads to reported results and suggested next steps. The plugin-dev plugin's command-development reference in anthropics/claude-plugins-official presents this as Graceful Error Handling.